**One handler or two for an astronomy chat?**

During code review of a stargazing app's chat feature, two developers disagree. One wants a single handler for HTTP 500 and HTTP 529 from the Claude API; the other insists that they are different problems.

Each has a point. The causes differ: a 500 (`api_error`) comes from a temporary Anthropic service issue or a bug in API processing, while a 529 (`overloaded_error`) comes from high API demand or service capacity being reached. The first fix is shared: retry with exponential backoff, lengthening the wait after each failure. The Anthropic SDKs do this automatically for 5xx errors, with a default of `max_retries=2`.

The paths split only afterward. For persistent 500s, check status.anthropic.com. For 529s, consider a different model, spreading requests over time, or request queuing.